Finding out which rate limits a particular workspace has takes a GET request to /v1/organizations/workspaces/{workspace_id}/rate_limits. In Go, with the Anthropic SDK anthropic-sdk-go, the items arrive as `anthropic.WorkspaceRateLimit` values inside a `*pagination.PageCursor`, alongside an `error`. The method that does this is `client.Organization.Workspaces.RateLimits.List`. Here `workspaceID` is a string and `query` is an `anthropic.OrganizationWorkspaceRateLimitListParams` value.

```go
limits, err := client.Organization.Workspaces.RateLimits.List(ctx, workspaceID, query)
```